**Q: Books, payment processor, storefront. Which one should revenue come from?**

A: The books, when they are connected. That is the rule of thumb in the report-builder skill of Anthropic's Small Business plugin, which gives each kind of system a separate job. The books supply the revenue figure, payment processors supply fees and timing, and storefronts supply product-level splits. For a business running QuickBooks, Stripe and Shopify, that means revenue is read from QuickBooks while the other two add detail. The rule exists because one order can appear in all three systems, and summing them inflates revenue. The skill also tells Claude to state in the report which system the revenue number came from.